Admin API support on Claude Platform extends to two organization types, Claude Console and Claude Enterprise. The Admin API manages members and their roles in code, and the roles themselves depend on the organization type. A Claude Console organization has five organization-level roles: `user`, `claude_code_user`, `developer`, `billing` and `admin`. A Claude Enterprise organization has a different set of roles, which includes owners and a primary owner.